**Switching the reply language after many cached turns**

A tutoring app built on the Claude Messages API needs replies in Spanish starting halfway through a session. Adding that sentence to the top-level system prompt would invalidate the cached system prompt and every cached message after it. Where the model supports the feature, the app can leave that prompt as it is and append the sentence as the text of a new entry, known as a mid-conversation system message:

```json
{"role": "system", "content": "Reply in Spanish for the rest of this session."}
```